**Where Slack IDs and instructions go in a Claude Tag channel resource**

*Question: I've got the workspace and channel IDs from Slack plus a couple of lines of guidance for Claude. Which attributes take what?*

In Anthropic's Terraform provider, `anthropic_beta_claude_tag_slack_channel` sets a channel up in Claude Tag and manages its settings. Slack's own IDs belong in `slack`, and the configuration belongs in `settings`:

```hcl
resource "anthropic_beta_claude_tag_slack_channel" "releases" {
  slack = {
    workspace_id = "T01ABCD2EFG"
    channel_id   = "C0123456789"
  }

  settings = {
    enabled      = true
    instructions = "Keep replies short and list blockers first."
  }
}
```

Running `terraform apply` turns Claude on in the channel and stores the instructions. If the channel was already set up, that first apply irreversibly clears stored settings missing from `settings`. The underlying Claude Tag API is in beta, for Claude Enterprise organizations only.